Assignment required is a Microsoft Entra setting for the two Claude applications that make up Claude's Microsoft 365 connector. In a tenant that allows user consent, setting it on both applications means only an administrator can approve their permissions, and only the people who are assigned can use the connector. It is one of two supported ways to get group-based access for work or school accounts; the other is scoping a Conditional Access policy to specific security groups.